Emailing a high-spending Claude Enterprise member about their usage needs an address, and checking their spend limit needs a user ID. Both are present on the cost rows that the Usage and Cost Analytics API returns when results are grouped by actor, next to the spend figure. The address is in `group.actor.email_address` and the ID is in `group.actor.user_id`. The spend is counted in minor units (cents, for example) of the row's `cost.currency` and is found in `cost.amount`.